A tech lead runs a Claude Code agent team on a refactor, and one teammate keeps declaring itself finished while lint errors remain. She has been messaging it by hand each time to carry on.

The `TeammateIdle` hook in Claude Code automates that nudge. A hook is a handler that Claude Code runs at a set point in a session, and this event fires when an agent team teammate is about to go idle after finishing its turn. Her lint script has two ways to keep the teammate working. It can print a message to stderr and exit with code 2, in which case the teammate gets that stderr text as feedback. It can instead return JSON:

```json
{"decision": "block", "reason": "Lint is still failing. Fix the errors before stopping."}
```

Here the teammate receives the `reason` string. In both cases it continues working.